Two teams at a game studio want the same helper, an agent that searches a repository of level scripts and patches typos in dialogue files. One team calls the Claude API directly, while the other works through Claude Platform on AWS, and they wonder whether only one of them can have ready-made file tools.

Both can. The agent toolset of Claude Managed Agents, its built-in tools for shell commands, files and the web, is offered through the Managed Agents API on the Claude API and on Claude Platform on AWS. On both platforms its status is beta, for all models. The helper can use `grep` to search text with regex patterns and `edit` to perform string replacement in a file. Each team includes `agent_toolset_20260401` when creating its agent and uses the required beta header, `managed-agents-2026-04-01`.